**Q: What triggers a `ccr_agent_proxy_anthropic_oidc_token_minted` event, and can I use it as a request log?**

The Compliance API records this activity when the Claude Code agent proxy mints a short-lived identity token for an anthropic_oidc credential. It is recorded per fresh token issuance, not per request.

That makes it unsuitable as a request log. The proxy has a short-lived token cache, and a request served from that cache mints no new token, so nothing of this type is recorded for it. Per-request detail for traffic the credential was injected into is available in the agent proxy network events. To list the mint events themselves:

```
GET /v1/compliance/activities?activity_types[]=ccr_agent_proxy_anthropic_oidc_token_minted
```